In the middle of one client's launch review, an associate takes a few minutes to set up a second client's engagement. He worries that doing so will pull him off the work he has open.

The `matter-workspace` skill is written to avoid that. It sits in the product-legal plugin of Anthropic's `anthropics/claude-for-legal` repository. After the intake interview, `/product-legal:matter-workspace new <slug>` produces three files in `matters/<slug>/`, where the slug is the matter's short name. It writes `matter.md` from a template, seeds `history.md` with a single "Opened" entry, and creates an empty `notes.md`.

The skill then tells Claude not to switch to the new matter automatically. Claude is to ask whether he wants to switch now, offering this command:

```
/product-legal:matter-workspace switch <slug>
```

Creating the second matter therefore leaves his launch review as the active matter.